**Our error rate is zero, so approvals must be fine, right?**

*Q:* We route end customers that Anthropic approved for zero data retention (ZDR) through our ZDR workspace and everyone else through the 30-day retention workspace. Monitoring shows only successful Claude API responses. Can that double as our approval check?

*A:* It can't. A request sent through the wrong workspace returns no error, so a successful response tells you nothing about whether the end customer is still approved, and Anthropic can withdraw an approval. Set up a scheduled job that retrieves each user profile by ID and reads `programs.efs.features.data_retention_exemption.status`. If the value is no longer `active`, move that end customer's requests back to the workspace with 30-day retention.